**Sessions stopped at `budget_reached`**

`budget_reached` is the `stop_reason.type` of a session that stopped at its budget. On a self-hosted Claude Managed Agents server, such a session can continue its turn when someone raises or removes the budget. If that turn must not go on, copy the session's files and then archive the session. Archiving needs no new pause, but it can't be undone, and the session can lose `/workspace`.